After months on a data pipeline, Adaeze noticed that her assistant recalled some of its self-written notes but seemed unaware of others that sat far down in a long notes file.

Claude Code has a loading limit that can explain this. Auto memory, the notes Claude writes for itself from a user's corrections and preferences, is loaded from a file called `MEMORY.md`. A session receives only up to the first 200 lines or 25KB of that file. Auto memory is also loaded only into sessions that have auto memory turned on.

Adaeze can check two things: whether auto memory is on for the session, and whether the missing notes fall past the 200-line or 25KB mark of `MEMORY.md`. Instructions she wants present every time can go in a CLAUDE.md file, which loads into every session.